A frontend developer wants a sandboxed command to start a development server on her Mac. Her teammates use Windows and Linux, and she wonders whether one setting covers everybody.

The setting in Anthropic Sandbox Runtime (srt) is `network.allowLocalBinding`, a boolean that defaults to false and lets sandboxed commands use local ports directly.

```json
{
  "network": {
    "allowedDomains": [],
    "deniedDomains": [],
    "allowLocalBinding": true
  }
}
```

Its effect depends on the operating system. On macOS, commands can bind and accept on any local port and connect to `localhost` on any port. On Windows, they can connect to loopback addresses on any TCP or UDP port, and the setting is part of the machine-wide install. On Linux it is ignored, because the sandbox has its own network namespace, whose loopback is always usable and is not the host's.